**Lab exercise: cache a product manual and inspect the usage counters**

In this lab you add prompt caching to a Claude Opus 5.6 request with the Anthropic PHP SDK. Begin by storing a long product manual in `$longSystemPrompt`.

**Step 1: mark the system prompt.** Pass `system:` as an array of text blocks and attach `cacheControl` to the last block. Here there is only one.

```php
use Anthropic\Client;

$client = new Client();

$message = $client->messages->create(
    model: 'claude-opus-5-6',
    maxTokens: 16000,
    system: [
        ['type' => 'text', 'text' => $longSystemPrompt, 'cacheControl' => ['type' => 'ephemeral']],
    ],
    messages: [['role' => 'user', 'content' => 'Summarize the key points']],
);
```

**Step 2: read the counters.** The returned message reports cache activity in two usage fields. Print both, run the script twice and compare the output to check for a cache hit.

```php
echo "created: {$message->usage->cacheCreationInputTokens}\n";
echo "read: {$message->usage->cacheReadInputTokens}\n";
```

**Step 3: set a one-hour lifetime.** The marker accepts a `ttl` key for time to live. Replace the marker with this version:

```php
'cacheControl' => ['type' => 'ephemeral', 'ttl' => '1h']
```

**Step 4: let the SDK call choose the position.** So far you have placed the marker by hand. The alternative is the top-level `cacheControl:` argument of `$client->messages->create(...)`, which automatically places the marker on the last cacheable block. Remove the key from the system block, use the top-level argument, and look at the two counters again.

**Question for your notes.** Suppose the manual were split into three system text blocks and you were marking them by hand. Which block gets `cacheControl`? The third one, because it is last.